Where should an app record that a declined Claude request gets retried on a different model? One toggle shared by many callers seems convenient, and so does a cached value, but either can drift and leave some call uncovered without producing any error. The advice on Claude Platform for requests refused by a safety classifier is to set fallback on the request itself.